**Design note: choosing and naming tools for a Claude reminder assistant**

**Context.** This design follows the reminder example in the Claude Academy course on Claude with Google Cloud's Vertex AI, written in Python. The application has to give Claude real-time information and let it perform an action. Tool functions are the mechanism for this: Python functions that Claude can call whenever it needs additional data to help a user.

**Decision 1: three tools, one per need.**

| Need | Tool |
|---|---|
| Claude has to know the current date and time | Get the current date/time |
| Claude isn't perfect at date-time addition | Add a duration to a date |
| The application needs a way to set a reminder | Set a reminder |

**Decision 2: names state their purpose.** Every function name and every parameter name should clearly indicate what it does. For the first tool, the function is `get_current_datetime` and its parameter is `date_format`, as in the call `get_current_datetime("%H:%M")`. The other two tools should be named to the same standard.

**Decision 3: a shared structure.** The course's weather tool, `get_weather`, serves as the model for how each function is laid out. It has a descriptive name, raises a `ValueError` if the location is empty, and otherwise calls a weather API and returns JSON. A sketch of that order:

```python
def get_weather(location):
    if not location:
        raise ValueError("Location cannot be empty")
    # Weather API call goes here; return JSON
```

Each reminder tool should likewise check its input first and fail with a clear message when the input is unusable.